Session recordings from a speech-therapy practice are transcribed, and a developer wants Claude to turn them into progress summaries that name each patient. Her launch is on hold because she believes she needs two agreements: one for health data, and a second promising that nothing is stored after each reply.

Only the first is needed. The transcripts contain protected health information (PHI), meaning individually identifiable health information, and HIPAA readiness is the Claude API arrangement for organizations that handle it. Zero data retention (ZDR), under which Anthropic does not store prompts or responses at rest after returning the response, is not required on top of it. She can drop the second request, get a signed Business Associate Agreement (BAA) and a HIPAA-enabled organization, and build on features that Anthropic's feature eligibility table lists as eligible for HIPAA readiness.